**Q: My unattended Claude Code session shows "Permission for this tool use was denied. It requires approval, and this session has no approval surface". Is it stuck waiting for me to approve something?**

No, nothing is waiting for your answer. That text can open the denial Claude reads when the `permissions.denyInsteadOfPrompting` setting refuses a tool call:

```text
Permission for this tool use was denied. It requires approval, and this session has no approval surface
```

It is a report of a refused call, not a permission prompt. With `denyInsteadOfPrompting` set to `true` (Claude Code v2.1.319 or later), Claude Code denies a call that would otherwise have waited on a prompt, and the turn continues. To allow most such calls, answer them from a `PermissionRequest` hook.